**The PreToolUse hook event in Claude Code**

PreToolUse is a Claude Code hook event that fires between two steps: after Claude has created the parameters for a tool and before the tool call is processed. A hook is a handler, such as a shell command, that Claude Code executes automatically at a set point in its lifecycle. Through PreToolUse decision control, the handler can allow, deny, ask, or defer the tool call.